**Async tools move safety gates into your code**

Async tools on the Claude API let a slow custom tool call stay running while Claude goes on working. On a model that supports the feature, Claude can use that time to call a risky tool, such as a deploy or a payment, before an approval or a check has passed. An unfinished call doesn't hold Claude back. Any approval or check that protects such a tool must therefore be enforced by the application's own code.